A warehouse operations agent on Claude Opus 5.6 exposes 60 tools, all marked `strict: true`, and names `claude-opus-5-5` as its backup model. After the ID changes to `claude-fable-5-2`, requests come back with a 400 error.

Strict tools are part of structured outputs, and Claude Fable 5.2 has lower schema complexity limits than Claude Opus 5.6. One example is the cap on strict tools: 20 on Claude Fable 5.2, against 256 on Claude Opus 5.6. Any request that exceeds a limit returns a 400 error, so 60 strict tools are too many. The developer brings each request to 20 strict tools or fewer and checks it against the other schema complexity limits as well.

The backup needs attention in the same migration. A fallback model of `claude-opus-5-5` has to be replaced with one of Claude Fable 5.2's permitted fallback targets.